**I dedupe Managed Agents stream events by `event.ID` in Go, so I passed `event.ID` to `AgentMessageText` too. Is that the correct key?**

No, the lookup uses a different field. When an `event_delta` (a partial update for a live preview) arrives on a Claude Managed Agents stream, pass the delta's `EventID`:

```go
// on an event_delta:
textSoFar := acc.AgentMessageText(event.EventID)
```

Here `acc` is your `anthropic.BetaManagedAgentsEventAccumulator`. The result is all of the agent message's text received up to that point, not just the newest fragment, so display it in place of the earlier preview. For this to work in the Anthropic Go SDK, open the stream with `EventDeltas: []anthropic.BetaManagedAgentsDeltaType{"agent.message"}` and call `acc.Accumulate(event)` on every event that the stream delivers.